**Q: My wrapper returns a tuple of the generated text and the reason generation ended. The request side is ported from Text Completions to Messages in the `anthropic` Python SDK. How do I fill in that tuple now?**

For the text, collect the blocks of `message.content` whose `type` is `"text"`. They hold what `completion.completion` used to hold. For the reason, keep reading `stop_reason`.

```python
text = "".join(b.text for b in message.content if b.type == "text")
return text, message.stop_reason
```

Two `stop_reason` values carry over from Text Completions: `"stop_sequence"` and `"max_tokens"`. A normal completion now reports a new value, `"end_turn"`. Check whatever consumes your tuple, because logic written for the completions endpoint has never seen `"end_turn"` and needs to treat it as the ordinary finish.